**Less insecure token storage and more layered controls in MCP authorization**

Long-lived tokens are less likely to end up in insecure storage when refresh tokens are withheld from clients that never advertised support for them. Authorization Servers also gain room to add their own security controls through a risk-based assessment step, which provides defense in depth. These are the two security benefits claimed for the Model Context Protocol (MCP) by SEP-2207, OIDC-Flavored Refresh Token Guidance, created 2026-02-04.